**Swapping in a summary between turns**

Mei's interactive fiction game keeps one long conversation per player, and she refuses to freeze a scene while old chapters are condensed.

Background compaction on the Claude API handles it. Once the prompt passes a size she chooses, she submits an on-demand summary request (beta `compact-2026-09-04`, `compaction={"type": "summarize"}`) to a background thread on a copy of the history and notes how many messages it covers. In this Python code, `summarize` sends that request and `pool` is a `ThreadPoolExecutor`:

```python
# after a turn, once the prompt is large enough
pending, held = pool.submit(summarize, system, list(history)), len(history)

# before a later turn
if pending and pending.done():
    summary, pending = pending.result(), None
    if summary.stop_reason == "compaction":
        history[:held] = [{"role": "assistant", "content": summary.content}]
```

Only the first `held` messages are replaced, and only when `stop_reason` is `"compaction"`. Turns played in the meantime stay after the summary. The game's regular requests need the same beta once the history holds a summary.